`max_tokens` on Claude Fable 5.2 and Claude Mythos 5.2 is a hard limit on total output, meaning thinking plus response text. It differs from the effort parameter, which is a behavioral signal for how many tokens the model spends and not a cap. When effort is `high` or above, which includes `xhigh` and `max`, set a large `max_tokens` in the Messages API request so that the limit has room for both the thinking and the reply.